Four abilities matter to an application supervising a live Claude Managed Agents (beta) session: passing events in, receiving responses as a stream, stopping the work partway with an interrupt, and pointing it in another direction mid-run. An interrupt has a side effect worth handling, because it can close a custom tool call before the application runs it, and such a call should be skipped. All four abilities come from the session event stream.